**Get Work Item on Claude Platform on AWS**

Get Work Item, the beta endpoint that retrieves one unit of work from a self-hosted environment, uses AWS credentials rather than a Claude API key on Claude Platform on AWS. The curl request goes to a regional host, is signed with `--aws-sigv4`, and sends the session token and workspace ID as headers.

```bash
curl https://aws-external-anthropic.$AWS_REGION.api.aws/v1/environments/$ENVIRONMENT_ID/work/$WORK_ID \
    -H 'anthropic-version: 2026-10-21' \
    -H 'anthropic-beta: managed-agents-2026-04-01' \
    --aws-sigv4 "aws:amz:$AWS_REGION:aws-external-anthropic" \
    --user "$AWS_ACCESS_KEY_ID:$AWS_SECRET_ACCESS_KEY" \
    -H "x-amz-security-token: $AWS_SESSION_TOKEN" \
    -H "anthropic-workspace-id: $ANTHROPIC_AWS_WORKSPACE_ID"
```